**Q: New to OAuth here. How do I stop a forged request from hitting my Zoom App's callback URL?**

Always validate the OAuth `state` parameter, which protects against CSRF (cross-site request forgery). In the Zoom Apps security guide from the partner-built Zoom plugin (`anthropics/knowledge-work-plugins`), the app generates a random value before the redirect, saves it in the session, and compares it on the callback. A mismatch gets HTTP 403, and the token exchange proceeds only after the check passes.

```javascript
const crypto = require('crypto');

const state = crypto.randomBytes(16).toString('hex');
req.session.oauthState = state;

app.get('/auth', (req, res) => {
  if (req.query.state !== req.session.oauthState) {
    return res.status(403).send('Invalid state - possible CSRF attack');
  }
  // Proceed with token exchange
});
```